The `tracer_provider` key, inside the `open_telemetry` option of the Anthropic Python SDK client, tells that client which OpenTelemetry tracer provider to use. Its value is the provider object, the thing through which the SDK's spans for Claude API calls are created. The key is set when the client is constructed, as `Anthropic(open_telemetry={"tracer_provider": provider})`.

```python
from anthropic import Anthropic
from opentelemetry.sdk.trace import TracerProvider
from opentelemetry.sdk.trace.export import ConsoleSpanExporter, SimpleSpanProcessor

provider = TracerProvider()
provider.add_span_processor(SimpleSpanProcessor(ConsoleSpanExporter()))

client = Anthropic(open_telemetry={"tracer_provider": provider})
```